**Q: Why is the Claude for Manufacturing intake skill so strict about citations, and what does it do when a customer gives a quantity range or price breaks?**

The `customer-inquiry-intake` skill requires every extracted field to carry its source, meaning which file and which page, so the estimator can verify it without re-reading the package. Its reasoning is that an estimator who cannot trace a number will re-derive all of them, and then the skill has saved nobody anything.

A quantity range or a set of price breaks is never averaged; quantities go into the intake form as a structure. The skill's reason is that setup amortizes across quantity, which is why unit price drops with volume.